**Updated Claude Code and now commands in the sandbox can't see my SSH or cloud logins. Bug?**

It's intentional. Claude Code 2.1.341 (December 9, 2026) changed sandboxed commands so that, by default, they no longer read saved SSH, cloud and similar logins. You have two ways to restore access. To allow one login, use the `sandbox.filesystem.allowRead` setting. To allow all of them, set `sandbox.credentials.preset` to `"none"`:

```json
{
  "sandbox": {
    "credentials": {
      "preset": "none"
    }
  }
}
```

If a command needs just one login, `sandbox.filesystem.allowRead` is the narrower choice, because the `"none"` preset makes every saved login readable again.